An entry of type `thinking_mismatch_allowed` in a Claude Messages API response marks a thinking block that failed the preserved-thinking check without being enforced against. The check tests whether a replayed block still matches the conversation that produced it. Such entries are listed in `input_transformations` when the request carried the beta header `thinking-binding-controls-2026-08-01`, left out the `block_binding` field and got no error. In this mode the header does not turn enforcement on, and the input that reaches the model stays the same.